A migration from Amazon Bedrock to Claude Platform on AWS, the offering that Anthropic operates and that you reach through your AWS account, requires changes across the entire integration. Eight areas change: the SigV4 signing context, the base URL, the API format, the model IDs, the SDK client and package, the streaming format, the request headers, and region availability. The move also provisions a new Anthropic organization. SigV4 signing remains a supported way to authenticate on the new platform.